**Do I need a try/except for the case where the Claude API discards a picture from an MCP tool?**

An omitted image doesn't halt anything, so there is no failure to catch for it. When the MCP connector (the beta Messages API link to remote Model Context Protocol servers) leaves an image out of an `mcp_tool_result`, the response continues. You and the model, for example `claude-opus-5-6`, both receive a placeholder `text` block in the image's place saying that an image was left out.

The placeholder's wording can change, so logic that compares it against an exact string is fragile. Look at each content block's `type` and read it as an image only when the type is `image`. Images require the `mcp-client-2026-11-21` beta header in the first place.